"Revenue grew from $XXM in 2020 to $XXM in 2024, representing a XX% CAGR. This growth was driven by..." is the template for leading with numbers: starting revenue, ending revenue, the compound annual growth rate, and then the causes. Claude gets historical data from the financial model's `Income Statement` tab and revenue trends from its `Revenue Model` tab, then interprets them in 1,200-1,800 words. The result is the Historical Performance analysis in Phase C of Task 5 (Report Assembly) of the initiating-coverage skill, in Anthropic's financial-services repository.